# How to roll out Claude in Chrome for Claude Desktop on 3P

Claude in Chrome is Anthropic's extension for Google Chrome and Microsoft Edge. These steps connect it to Claude Desktop on third-party (3P) in an organization managed from the Enterprise Admin Console, the only kind of 3P organization that can use it.

## Admin steps

1. Sign in to claude.ai, go to **Organization settings** and open the **Claude in Chrome** page. Turn on **Enable for your team**.
2. Stay on that page and select a site model. Claude in Chrome can work everywhere apart from the sites you block, or nowhere apart from the sites you allow.
3. Fill the list with the **Add websites** button. Choose with both browsers in mind, because the built-in browser in Claude Desktop follows the same site permissions for your organization.
4. Check the app versions on your devices. If any of them runs a release earlier than Claude Desktop 20.24353.0, open **Connectors** under **Desktop 3P** and leave **Allow local MCP servers** switched on. Those earlier releases won't connect to Claude in Chrome while the switch is off.

## Device steps

5. Get the extension onto each macOS or Windows device. Users can add it to Chrome or Edge from the Chrome Web Store, or you can deploy it to them through Chrome's management policies.
6. Ask each user to sign in to the extension with the work account that they use in Claude Desktop. It has to be the same account in both places.

After the sign-in, Claude Desktop connects to the extension automatically, and Claude can use that browser in the user's tasks and Code sessions.